An online marketplace needs to tag millions of product listings with categories. The developer has been relying on keyword rules because she assumed a language model would cost too much per listing.

Claude Haiku 5.5 is worth pricing out. It costs from $0.10 per million input tokens and $0.50 per million output tokens. These are starting prices, so she should check Anthropic's full price list before fixing a budget. Claude Sonnet 5.6, by comparison, costs $2 and $10.

Claude Haiku 5.5 has a 1M-token context window and 128K maximum output on the synchronous Messages API. It offers adaptive thinking, in which the model decides how much to think, steered by the effort parameter. Effort defaults to `medium` on the Claude API. The reliable knowledge cutoff of Claude Haiku 5.5 is June 2026.